Yusuf administers an infrastructure repository where typing the right comment on a pull request makes Atlantis apply changes. A colleague wants Claude to handle review feedback there automatically, and Yusuf needs to know whether that could set anything off.

It could. Under Claude Code's auto-fix, which watches a pull request and responds to CI failures and review comments, Claude may reply in GitHub review threads while resolving them. The replies are posted with the user's GitHub account and appear under that username, though each is labeled as coming from Claude Code so reviewers know the agent wrote it.

Those replies can trigger comment-driven automation such as Atlantis, Terraform Cloud, or custom GitHub Actions that run on `issue_comment` events. Yusuf should review the repository's automation before anyone enables auto-fix, and consider disabling it for repositories where a PR comment can deploy infrastructure or run privileged operations.